**Does Anthropic's plugin for financial advisors include anything for passing a prospect's details along to analysts?**

Yes. Claude for Financial Advisors, Anthropic's plugin of ready-to-run workflows for Claude Cowork, includes an analyst handoff template as part of its prospect-intake skill. The file is in the GitHub repository anthropics/claude-for-financial-advisors at this path:

```
skills/prospect-intake/templates/analyst-handoff-template.md
```

The template lays out an internal document for the analyst team that builds the full proposal for a prospect. Its readers are those analysts, and the prospect is not meant to receive it. The plugin's README describes the project as a reference implementation that is not actively maintained or monitored and is provided AS IS, without warranty.